A public client, in the beta feature signing in with Claude, is an app that sends no client assertion. Among the client authentication parameters, `client_id` is the only one it includes. Both styles of authorization request are open to it: a standard request, which carries parameters in the query string, and a pushed authorization request, which carries them in the request body.